# Moving repeated instructions into skills on Claude Managed Agents (TypeScript)

Suppose your application pastes the same long block of spreadsheet conventions and modeling steps into every conversation with a finance agent. A prompt is a conversation-level instruction, suited to a one-off task. Guidance that recurs belongs in a skill: a reusable, filesystem-based resource holding domain-specific workflows, context and best practices. Skills load on demand, so you stop supplying the same guidance in conversation after conversation.

**Step 1: separate generic from organization-specific.** Anthropic provides pre-built skills for common document tasks: PowerPoint, Excel, Word and PDF. General Excel handling can come from the pre-built skill, which you reference by its name, `xlsx`.

**Step 2: turn your own conventions into a custom skill.** Custom skills are created in your organization through the Skills API. That API is out of beta and takes no beta header. The skill's ID, such as `skill_abc123`, is what you reference next, optionally with a `version`.

**Step 3: attach both to the agent.** Agent creation uses the `managed-agents-2026-04-01` beta header. With the TypeScript SDK:

```ts
const agent = await client.beta.agents.create(
  {
    name: "Financial Agent",
    model: "claude-opus-5-6",
    system: "You are a financial analysis agent.",
    skills: [
      { type: "anthropic", skill_id: "xlsx" },
      { type: "custom", skill_id: "skill_abc123", version: "latest" },
    ],
  }
);
```

`version` is optional for both kinds of skill and defaults to `"latest"`.

**Step 4: delete the pasted block.** The agent uses its skills automatically when they are relevant to the task at hand, which is how a general-purpose agent becomes a specialist. Keep in the prompt only what is particular to the current request, such as which quarter to analyze.